**The Linked billing linking email**

The linking email is the message Anthropic sends a customer when linking completes in Linked billing, the Claude Platform beta feature that bills an app's Claude API requests to the customer's organization. It depends on the code exchange: the email goes out when the app's back end exchanges the code after the customer approves. No email is sent if the customer approves but the back end never exchanges the code, or if the customer approves again while still linked.